Keeping a newly released model blocked in Claude Code until it has been listed became possible in release 2.1.283. The control is the managed setting `availableModelsMatch`: its value `"exact"` limits each entry in `availableModels` to the one model version that the entry names. A separate need, shutting out particular models that `availableModels` would otherwise let through, was met in the same release by a second managed setting, called `deniedModels`.